A wildlife conservation charity tracks its Claude add-ons in a hand-edited sheet with columns for who owns each, who can use it and what it contains. The developer wants those columns filled automatically.

Plugin objects from the Plugins API carry this information. Ownership and access appear in `owner`, `marketplace_id`, `created_by`, `organization_installation_preference` and `organization_installation_preference_inherited`. Contents appear in `components`, `content_scan` and `reach`:

```json
{
  "content_scan": { "status": "completed", "assessment": "pass", "reason": null },
  "components": [
    { "type": "mcp_server", "name": "crm", "description": null }
  ],
  "reach": "remote"
}
```

Each component has a `type` such as `skill` or `mcp_server`, a `name`, and a `description` that can be `null`, which the import must handle.

Reading works with an Enterprise Admin API key holding `read:plugins`. Only Claude Enterprise organizations qualify; Claude Console organizations and those with HIPAA readiness enabled do not.